**Which Claude API trace delivery errors are probably my own typo in the destination form?**

Three errors likely trace back to how the OpenTelemetry destination is configured:

- **HTTP error (status 401) or (status 403):** an authentication header is wrong.
- **HTTP error (status 404):** the path in the **OTLP endpoint URL** or the **Traces endpoint URL** is wrong.
- **Redirect (status 3xx):** the endpoint redirected the request. The Claude API doesn't follow redirects, so enter the URL that the endpoint redirects to.

A `3xx` redirect also makes the API disable the destination. After you fix the URL, confirm it with **Send test** and click **Enable** on the destination's page in the Claude Console.